**I set my Claude Code window to 1M, walked away for a while, and came back to a compacted conversation that was nowhere near that size. Did my setting get ignored?**

Probably not. The auto-compact window, which you set with a command like `/autocompact 1M`, controls how full the context can get before Claude Code compacts the conversation. Idle compaction is a separate trigger: a conversation you leave idle can still compact below the size you set. The `idleCompaction` setting governs when Claude Code compacts an idle conversation, and turning idle compaction off prevents what you saw. To confirm that your 1M size is in effect, run `/autocompact` with no value, which shows the session's current auto-compact window.